Before asking anyone to sign in again to repair an LLM gateway connection or a Foundry direct connection (a direct link to a Microsoft Foundry resource), an IT team owes the user a warning about data loss. Saved Outlook conversations disappear, along with the user's writing style and whatever Claude has learned about how they write. The action that removes them is logging out of Claude for Outlook, the Claude add-in for Microsoft Outlook.